Claude Tag (beta) gained the ability to use a person's own connectors in Slack channels, according to an entry Anthropic published in its Claude changelog on September 24, 2026. The entry, titled "Use your own connectors with Claude Tag in channels," is marked Beta. Under the feature, when someone makes a request in a Slack channel, Claude Tag can draw on that person's connectors, such as their calendar or drive, to handle the request. The changelog lists it under the Plugins feature, the Slack surface and the Team account type.